"Report" is the option for flagging a Claude username or profile that breaks Anthropic's rules for usernames and profiles. Open the profile, click the three dots, select "Report," and follow the steps. Two situations call for Anthropic's reporting form instead: when you can't open the profile, and when you have a trademark or copyright concern. Claude profiles and usernames are in beta on Ultra plans.